**Code review question: a colleague compares the checkpoint's first line to the `origin` value from the keys response and calls that our "ownership check". Is it sound?**

It isn't. In the Access Transparency transparency log (beta), the two checks prove separate things. A valid signature by a key in Anthropic's published key fingerprints establishes that Anthropic's transparency log service produced the checkpoint. The origin line, which sits inside the signed body, is what binds that checkpoint to one organization. The expected value has to come from outside the API under test, and the `origin` field of `GET /v1/compliance/transparency_log/keys` is informational only. Take your organization UUID from the Organization page in the Claude Console, build `axt.anthropic.com/<organization UUID>` yourself, and compare the checkpoint's origin line with that string.